Teams that want frontier developer features from day one, and that want AWS to take care of billing and sign-in, are the audience Anthropic names for one of its routes to Claude on AWS. On that route, developers get the full Anthropic API, and the account side (signing in and paying) runs through AWS. The offering is called Claude Platform on AWS.